**Q: I'm new to self-hosting Managed Agents sandboxes. Surely environment variables I give the worker process are hidden from the agent, so I can be relaxed about them?**

They aren't hidden. In a self-hosted sandbox for Claude Managed Agents (beta), commands that the agent runs can read the worker's environment variables, so anything you pass in is within the agent's reach. Keep the set small. The work item's secret, a credential Anthropic issues for a single session and that the worker usually receives as `ANTHROPIC_WORK_SECRET`, has two handling rules. Send it only to the sandbox serving that session, and never write it to a log. Check any debug output in your launcher, since printing the whole work item would include its `secret` field.